**Troubleshooting: the Messages API returns 429 while usage is below the rate limits**

*Symptom.* Requests to the Claude Messages API fail with HTTP 429 and error type `rate_limit_error`, yet the organization's input tokens per minute (ITPM) and output tokens per minute (OTPM) are under its rate limits. The failures began after traffic rose sharply, or after many requests went out within a few seconds.

*Likely cause.* The organization hit a ramp limit, which restricts how fast its token usage on one model can grow. A ramp limit can reject requests that the rate limits would allow.

*Confirming it.* The error type cannot settle the question, because ramp limits and ordinary rate limits both use `rate_limit_error`. Look at `error.details.error_code` in the response. On the Messages API, the value `ramp_limit_exceeded` marks a ramp limit. Read the message text as well. It usually gives the current ramp limit, the rate limit, and the step, which is how far above its recent per-minute peak the organization may go each minute. The step differs between models and can change, so take it from the message instead of from memory.

*Fix.*

1. Read the `retry-after` header and let at least that many seconds pass before retrying.
2. Keep traffic steady at a level where requests succeed.
3. Raise traffic by no more than one step each minute.

*Prevention.* When a scheduled or bulk job triggered the errors, change how it starts. Begin at a low rate and space requests evenly instead of releasing the whole workload at once.